Automatic syncing is how a Claude Enterprise organization with SCIM provisioning picks up changes from its identity provider (IdP) without an admin starting a sync. Whenever the IdP pushes member or group adds, removes or edits to WorkOS, the integration that connects the IdP to Claude, the organization receives them. It polls WorkOS for update events every minute and processes those events in a queue. The method is eventually consistent: syncs typically complete within minutes, but they can take several hours during periods of high system traffic.